To tie a log line to a specific browser call from Claude in Python, read the ID from the call context and fall back to `"-"` when there's no tool use on it. The member's name, for example `"get_page_text"`, tells you which operation was called. Both values arrive in an overridden `execute` on your beta browser toolset driver (Anthropic Python SDK):

```python
def execute(self, context, name, input):
    call_id = context.tool_use.id if context.tool_use else "-"
    print(call_id, name)
    result = super().execute(context, name, input)
    return result
```

This override offers Claude every default-on member, so switch off unserved ones in `configs`.